**Is there a way to get Claude to work with our Datarails numbers?**

Yes. Datarails FinanceOS has a listing on Claude's plugin marketplace, at claude.com/marketplace/plugins/datarails-financeos. The listing describes its purpose in one line: "Query and analyze your company's consolidated financial data from Datarails FinanceOS." The page carries an "Add to Claude" button. The plugin works as a connector between Claude and the financial data that a company has consolidated in Datarails, so a finance user can query that data and analyze it from Claude. The connector is read-only and does not alter the financial data in Datarails.